**Growth Tools in Claude for Small Business, Compared**

The Claude for Small Business plugin offers several ways to bring in and keep customers. They differ in whom or what they deal with and in what they produce.

| Tool | Focus | What it does |
|---|---|---|
| `/speed-to-lead` | New inquiries | Answers them on nights and weekends with real meeting times and logs them to the owner's CRM |
| `/grow-pipeline` and `/call-list` | Prospects | Find prospects resembling the business's best customers, write outreach in the owner's voice, and say who to call today |
| `/marketing-monday` | Marketing and market | Reports what's working, what customers are saying, and what competitors changed |
| `ad-manager` | Paid advertising | Reads paid-ad performance |

The clearest contrast lies between the first two rows. `/speed-to-lead` responds to people who have already made contact, while `/grow-pipeline` and `/call-list` go looking for prospects, using the company's best existing customers as the pattern.

`ad-manager` is a skill that the plugin's marketplace listing calls "the ads consultant that becomes an ads agent." Its data arrives by one of two routes. TikTok Ads performance is read natively through the TikTok Ads connector. Other ad platforms are reached through a Zapier connection set up by `build-connector`, the plugin's skill for linking tools that lack an official connector.

Not every growth job needs a command name. An owner can ask Claude in ordinary words to "turn this into a proposal," "plan next week's content," or "win back customers who stopped buying."